Three parts of a genealogy research tool call the same undocumented Claude API endpoint, and each wants the reply in a different form. The archiver wants plain bytes, the monitor wants the whole HTTP response, and the web view wants a decoded Go value. The developer has been writing conversion code for each.

In the Anthropic Go SDK, the variable passed by address as the last argument of `client.Post` can have any of four kinds of type: `[]byte`, `*http.Response`, any object that `encoding/json` can deserialize, or a model that the library defines. Each caller declares the type that it needs.

```go
var params map[string]any

var raw []byte
err := client.Post(context.Background(), "/unspecified", params, &raw)
if err != nil {
	// handle error
}
```

The monitor declares `var result *http.Response` and passes `&result`. The web view passes the address of its own JSON-decodable struct. The path `/unspecified` is a placeholder.